**Questions from a solo developer about scheduled reviews with Claude**

*I want my GitHub repositories reviewed regularly. Do I have to write an agent?*
Not necessarily. Claude Code routines are aimed at solo developers with that goal. You configure a prompt, repositories and connectors once, and Claude then runs the routine on managed infrastructure. As of August 26, 2026, routines were in research preview and ran on Claude subscription plans.

*When would I build it with the Claude Agent SDK?*
Build it when you want to operate the scheduler and the review environment yourself. The Claude Cookbook scheduled repository reviewer is meant for a recurring review that remembers its last pass, such as a docs-freshness sweep or a dependency audit. Read tools, permission rules and resumable sessions come from Claude Code, and you supply the schedule.

*What do I install for the Python version?*
Install two packages, then provide an Anthropic API key by placing `ANTHROPIC_API_KEY=your_key_here` in a `.env` file.

```
pip install -U "claude-agent-sdk>=0.2.140" python-dotenv
```

```python
from dotenv import load_dotenv
_ = load_dotenv()
```

*How much does trying it cost?*
Going through all of the notebook's live runs typically comes to about a dime of API usage. Runs of the companion script, `scheduled_review.py`, are in the same range.

*How do I see what a single run cost?*
Read its summary line, where each run reports its own cost.